Studies with mixed data types are easier to review when their samples are split by data type and layout, with a count, GSM range and estimated size per group. One example listing shows 42 PAIRED RNA-Seq samples at 87.4 GB and 7 SINGLE ones at 4.5 GB, then offers "RNA-Seq:PAIRED" and "RNA-Seq:SINGLE" as names for the `--subset` option. The listing comes from `groups`, a subcommand of `sra_geo_fetch.py` in the nextflow-development skill of Anthropic's bio-research plugin:

```bash
python scripts/sra_geo_fetch.py groups <GEO_ID>
```